**What is Circleback, and what does it have to do with Claude?**

Circleback is a meeting intelligence platform built on Claude, Anthropic's AI model, and it is the subject of a Claude Platform customer case study. The product takes what people say in meetings and turns it into structured, actionable insights. Its aim is to save teams hours and to eliminate information silos, the situation where knowledge stays stuck in separate tools or documents. The case study is titled "Circleback transforms meetings into structured insights with Claude." At the time it was written, Circleback used Claude Haiku 3.5 and Claude Sonnet 4 throughout its platform.